**`memory_versions().redact` in the Anthropic Rust SDK**

`redact(MemoryVersionRedactParams)` is the beta method of the Anthropic Rust SDK that redacts a memory version in a memory store. Called on `client.beta().memory_stores().memory_versions()`, it sends `POST /v1/memory_stores/{memory_store_id}/memory_versions/{memory_version_id}/redact`, and awaiting it returns `BetaManagedAgentsMemoryVersion`. The only other methods on this client are `retrieve` and `list`; it has no create, update or delete method.

```rust
// params: MemoryVersionRedactParams
client.beta().memory_stores().memory_versions().redact(params).await
// returns BetaManagedAgentsMemoryVersion
```